To assign one order, a pizza delivery dispatcher agent checks driver locations, then the oven queue, then traffic. The developer wants the reasoning dropped between orders but worries that it will vanish halfway through, since every tool answer travels back as a user message.

Thinking block clearing (`clear_thinking_20251015`), in the Claude API's context editing beta, treats those messages differently. A user message containing only `tool_result` blocks continues the assistant turn in progress. Any other user message starts a new turn, including one that puts text next to the results. With these arguments to Python's `client.beta.messages.create(...)`:

```python
betas=["context-management-2025-06-27"],
context_management={
    "edits": [
        {
            "type": "clear_thinking_20251015",
            "keep": {"type": "thinking_turns", "value": 1},
        }
    ]
},
```

the three checks share one turn and keep their thinking. When a request ends with a message that starts a new turn, such as the next order, a value of 1 clears the thinking from every earlier assistant turn.